While testing a skill for cleaning up lab inventory lists, a research technician opened the working files and found test definitions and grading results stored as JSON, a structured text format for data. She wanted to know what shape those files are supposed to have before she touched them.

Anthropic's skill-creator skill documents this in `references/schemas.md`. The skill, found in the `anthropics/claude-plugins-official` GitHub repository, has a `references/` directory for additional documentation, and `references/schemas.md` is the file listed in it. It gives the JSON structures for files such as evals.json and grading.json.

The `agents/` directory is the wrong place to look for file formats. That directory contains instructions for specialized subagents: the grader, the comparator and the analyzer. For the structure of evals.json or grading.json, the technician should open `references/schemas.md`.